Help-desk staff at an insurer see mixed reports about a claims connector that gets its tokens from a script. When the token service was down, some agents kept working, while others who had just opened the app were told the connector needed authentication.

This matches how Claude Desktop on 3P treats a managed MCP server's headers helper, the `headersHelper` executable that prints request headers. If the helper fails on a connection that is already open, Claude Desktop keeps the current headers. If it fails while the server is connecting, Claude Desktop shows the server as needing authentication.

Rejected tokens are handled as well. When the server answers HTTP 401 or 403, Claude Desktop runs the helper again. If the new headers differ from the old ones, it retries the request once. The help desk should therefore check the helper when such a server shows as needing authentication.